**Q: How do I make my Zoom Video SDK Linux executable remember where the SDK libraries live? Someone mentioned a CMake setting for it.**

That setting is RPATH, a library search path stored in the built binary and used at run time. The Qt5 dependencies guide in the partner-built Zoom plugin sets it in CMakeLists.txt with `set_target_properties`, giving both `BUILD_RPATH` and `INSTALL_RPATH` the same value:

```cmake
set_target_properties(${PROJECT_NAME} PROPERTIES
    BUILD_RPATH "${CMAKE_SOURCE_DIR}/lib/zoom_video_sdk"
    INSTALL_RPATH "${CMAKE_SOURCE_DIR}/lib/zoom_video_sdk"
)
```

Both properties point at `lib/zoom_video_sdk` under the project's source directory, which holds the SDK's bundled Qt5 libraries after setup. The guide recommends the CMake RPATH as a fix for the error "libQt5Core.so.5: cannot open shared object file".